While fixing a checkout page with Claude Code, a small online shop's owner keeps switching windows: over to the browser to type into fields, press the buy button and grab an image of the result, then back to the chat. He would like to stay in one place.

With the Stagehand plugin, which adds browser automation to Claude Code, those actions happen from the conversation with Claude. The plugin lets a user navigate pages, fill forms, click buttons, extract data, and take screenshots. He can ask Claude to go to the checkout page, enter values in its form, click the button, and capture a screenshot of what appears. The requests are written in plain language, because Stagehand controls the web browser through natural language.